A platform engineer named Tomasz has finished writing a skill for his company's Claude Code plugin and is about to hand it to colleagues. He has no systematic way to decide whether it is ready, and he would like something more reliable than a quick reread.

Anthropic's plugin-dev toolkit includes a skill called skill-development, which supplies a validation checklist meant to be run before finalizing a skill. The checklist has five groups:

- Structure: the files and frontmatter are in place.
- Description quality: the frontmatter description is written properly.
- Content quality: the body and bundled files meet the writing and size standards.
- Progressive disclosure: material is split so that detail loads only when needed.
- Testing: the skill behaves as intended in use.

Tomasz goes through the five groups in turn, ticking items off, and fixes anything unchecked before sharing the plugin.